`--transform id -r` and `--max-items N` are two scripting aids for list commands in Anthropic's `ant` CLI, the command-line client for the Claude API. The first prints bare IDs, one per line, in a form that composes with `xargs`. The second bounds how many results come back, which removes the need to pipe through `head`. Together they print at most five agent IDs from Claude Managed Agents (beta):

```sh
ant beta:agents list --transform id -r --max-items 5
```

`--limit` is a different flag that only sets the server page size.